# Trial records and group searches from web search: a comparison

Anthropic's Clinical Trial Forecast skill (anthropics/life-sciences repository) produces two kinds of registry output: a record for a single trial, and a group search, which is a list of related trials' NCT ids (ClinicalTrials.gov identifiers) for a query in `registry/queries.json`. According to the skill's `reference/sources.md`, both may be built from web search results, but only in a run that has no registry connector and no web fetch and that is permitted web search. Everything built by this route is marked, and the forecast report discloses it.

| | A trial's record | A group's search |
|---|---|---|
| Output | One file in the `trial_record` shape | A list of NCT ids |
| `"source"` value | `"web search (not the registry)"` | `"web search"` |
| Other markings | `"fetched_at"` as usual, plus `"field_sources"` | `"total": null`, plus a note that the list is incomplete |
| Rule on content | Only fields a result states | Only NCT ids that appear in the results |

The two `"source"` strings differ, and each belongs to its own output. In a record, provenance is tracked field by field: `"field_sources"` names the URL(s) that state each filled value.

For a group, Claude runs a few searches that combine the query's condition or drug with its status and phase. The pattern given as an example is:

```
<condition> phase 3 completed trial NCT
```

Web search alone cannot list a registry search completely. The group output therefore carries a null total in place of the registry's count, together with the note on incompleteness.